**Q: I'm new to Claude Code. If auto mode stops asking me for permission, who's watching what it does? Can I treat it as safe?**

A classifier model does the watching. In Claude Code's auto mode, Claude works without routine permission prompts, and the classifier reviews actions before they run, blocking those it judges risky. It looks for three things: actions that go beyond what you requested, actions aimed at unrecognized infrastructure, and actions that follow hostile content Claude read.

Don't treat it as a safety guarantee, though. Auto mode cuts down on prompts, but it does not guarantee safety. It suits tasks where you trust the general direction of the work. On sensitive operations, it is not a substitute for your own review.